The value of `retry-after` is a count of seconds: the wait before a Claude API request can be retried. Retries sent sooner might fail. A client can't assume the header is present on every 429 response. The 429 returned when an organization reaches its spend cap, the maximum it can spend on the API each calendar month, never carries it, and other 429s can also arrive without it.